**Read and Write Apple Notes extension for Claude: it has a delete tool, right?**

No, none is listed. The marketplace listing on claude.com for Read and Write Apple Notes, an extension that connects Claude to the macOS Notes app, shows four tools:

- `list_notes`
- `get_note_content`
- `add_note`
- `update_note_content`

The names line up with the four activities that the listing describes: listing, reading, creating and updating notes. The tagline uses the broader word "manage," but deletion appears neither among the tools nor among the described activities.